**The `/cd` command in Claude Code**

`/cd` moves a Claude Code session to a different primary working directory instead of adding a directory next to the current one.

```text
/cd <path>
```

The conversation is kept, and Claude Code loads the `CLAUDE.md` of the new directory. If you haven't worked in that directory before, you are prompted to trust the workspace. Later, Claude Code finds the moved session when you run `--resume` from the new directory.